A translational scientist joining a trial team asks three things: whether previously treated patients can enroll, whether stored tumor samples are enough, and what each participant must agree to.

Anthropic's clinical-trial-protocol skill, in the anthropics/healthcare repository, has Claude address each in the Section 5.1 inclusion criteria. It writes 1-2 prior-treatment criteria, stating that participants are treatment-naive or that specific prior treatments are required, with washout periods (waiting times after earlier therapy) if prior treatments are allowed. If applicable, it writes 0-2 tissue or biomarker criteria, which specify archival versus fresh biopsy and processing requirements, and any required biomarker status such as PD-L1 expression or HER2 status. Two consent and compliance criteria complete the set: the ability to understand and provide written informed consent, and willingness and ability to comply with study procedures and follow-up.